**Q: Did the International Rescue Committee's team in Burkina Faso actually want to keep the Claude dashboards, or was it a one-off experiment?**

They wanted to keep them. In a conversation with Anthropic, Kristy Crabtree, Global Lead of Technology for Programs at the International Rescue Committee (IRC), said the Burkina Faso team wants to continue using the offline health-data dashboards built with Claude during the pilot. She added that she thinks the team "might protest if we refused." Her reason was practical: the team was already taking action based on the visualizations. The dashboards are light HTML files into which staff drag and drop a facility's Excel file, so they work without connectivity.